In a secondhand furniture finder, the main agent keeps fetched pages short and tunes searches to the buyer's area. One helper reads long restoration guides and needs more page text. The developer fears that the main agent's smaller cap will win.

On Claude Managed Agents (beta, header `managed-agents-2026-04-01`), two settings are involved. `max_content_tokens`, a positive integer on `web_fetch`, caps how much fetched page content enters the context. `user_location`, on `web_search`, localizes results. Unlike domain lists, these are not combined in a multiagent session. A thread picks a value in this order:

1. its own tool configuration, if the value is set there
2. the agent that called it
3. the current configuration of the session's agent

Setting a larger `max_content_tokens` on the helper's `web_fetch` entry therefore takes effect for that helper. With `user_location` left unset on the helper, its searches use the caller's value.